`makebox-pinterest-manager` is a Pinterest content manager for the user's own accounts, included in the MakeBox for Pinterest plugin for Claude. According to the plugin's listing, it writes Pins from real facts, plans calendars, and publishes and schedules each approved Pin. It also organizes boards and reads analytics, so its description spans most of the plugin's Pinterest work.